**Vault (`BetaManagedAgentsVault`) in Claude Managed Agents**

A vault, in the Claude API's Managed Agents beta, is a store for credentials that agents use during sessions. The API represents it as a `BetaManagedAgentsVault` object, whose `type` field reads `"vault"` in responses. A vault is identified by an ID such as `vlt_011CZkZDLs7fYzm1hXNPeRjv`, and it carries a human-readable `display_name` and a `metadata` map. The Update a Vault endpoint, `POST /v1/vaults/{vault_id}`, returns an object of this type.